Models with thinking always on can raise the output bill of a Claude API workload that migrates to them. A workload that previously ran without thinking can bill more output tokens after the move. Disabling `thinking` unchecked is not the answer, since some current models return a 400 error for a disabled or budgeted configuration. Where thinking is always on, effort (`output_config.effort`) is the main control over thinking spend. Effort trades capability for cost, so test levels against an eval.